A coding agent built on Claude is supposed to generate a changelog file, and a pass/fail check decides whether a new prompt gets kept. The check passes on one laptop and fails on another with identical agent output. An old changelog was already sitting in one developer's repository.

Graders that an eval's gates depend on need a spot-check for two properties. Each must read the artifact the agent actually writes. And nothing outside the fixture, the case's controlled test setup, should be able to flip the result: host repo state, pre-seeded files and the wall clock are typical culprits. A grader that escapes its fixture measures the environment instead of the agent. Here the team should make the grader read the changelog the agent produces, then confirm this before starting to hill-climb on the eval.